A florist's gift-message suggester on ECS never gets as far as calling Claude. The step that asks AWS for an identity token stops with a complaint that no such operation exists, and the developer has already checked the spelling twice.

The call is AWS STS `GetWebIdentityToken`, which supplies the token that Workload Identity Federation (WIF) exchanges for Claude API access. Two checks apply to this error.

First, the API is available only on regional STS endpoints, so the STS client should be pinned to a region such as `us-east-1`. In Python with boto3:

```python
sts = boto3.client("sts", region_name="us-east-1")
```

The `aws` CLI equivalent is `--region us-east-1` on `aws sts get-web-identity-token`.

Second, the installed version of the AWS SDK has to include the API, so the developer confirms which version the task actually runs.